# Decision guide: channel or monitor in a Claude Code plugin?

Both components bring outside events into a Claude Code session, but they work differently.

**Choose a channel when an external system has messages to send.** A channel lets something like a chat app deliver messages into a session. Inside a plugin it has two parts: one of the plugin's MCP servers, and an entry in the `channels` array of `.claude-plugin/plugin.json` that binds to that server. The entry's `server` value has to match a key in `mcpServers`.

**Choose a monitor when a shell command can observe the event.** A monitor runs in the background for the entire session, and whatever it prints arrives as notifications to Claude. Claude can then respond to a log line or status change without anyone asking it to watch. The command executes in a shell in the session's current working directory, holds the user's full permissions, and is not inside the sandbox.

**Let configuration needs settle close calls.** A channel can prompt the user for its own settings. Its per-channel `userConfig` has the same shape as the manifest's top-level `userConfig` key, and the server's `env` can use the result, as in `"BOT_TOKEN": "${user_config.bot_token}"` for a `telegram` server.

A monitor has no such access. Its `command` can use plugin path variables such as `${CLAUDE_PLUGIN_ROOT}` and `${ENV_VAR}` values from the environment, but `${user_config.*}` is never supplied, and referencing it prevents the monitor from starting. The `CLAUDE_PLUGIN_OPTION_<KEY>` variables are also absent from monitor processes.

| Need | Use |
| :- | :- |
| Messages from a chat app | Channel |
| Following a local error log | Monitor |
| A token collected through `userConfig` | Channel |